**Q: Someone left an API key in a plugin we distribute to our Claude Enterprise org. I uploaded a clean version, so we're fine now, right?**

Not yet. Claude keeps every version of an organization plugin, so the version with the key still exists, and members who can see the plugin can open earlier versions and read their files. Reverting to an older version doesn't remove the file either, and you can't delete a single version.

Change the key first, because people may already have a copy of it. The same goes for a password. Then delete the whole plugin and add the fixed one again, which is the way to take a file out of all versions. This applies to organization plugin marketplaces on both Team and Enterprise plans.